**Q: What's Anthropic's concern with GLM-5.3?**

Anthropic's concern is the pairing of strong offensive capability with missing protections. In an article dated September 29, 2026, titled "GLM-5.3 and the spread of advanced cyber capabilities," Anthropic said that GLM-5.3 can autonomously build end-to-end cyber exploits. It then drew a contrast with other frontier models: unlike them, Anthropic said, GLM-5.3 "was released without meaningful safeguards to limit misuse." Both statements, the one about autonomous exploit building and the one about the lack of safeguards at release, are Anthropic's claims about the model.